Before his team connects Claude to their Sumo Logic account, an IT administrator at a hospital supply firm needs two answers: how will the connection sign in, and does anything have to be switched on first?

The Sumo Logic plugin for Claude supports OAuth 2.0 authentication, and it uses regional endpoints that are specific to the Sumo Logic deployment. For him this means the endpoint depends on which deployment his company's account is on.

The account itself has one stated requirement: it must be a Sumo Logic account with MCP Server access enabled. That access is enabled by default, so an account still on its default setting already meets the condition. He only needs to confirm that nobody turned it off. Once connected, Claude can reach logs, security insights, alerts and dashboards in that environment.